**Q: Managed Agents on AWS: covered in Anthropic's government rollout webinar?**

Yes, it was one of four agenda items for "Best Practices for Government: Expanding Claude Across Your Department", the Anthropic webinar scheduled for January 20, 2027. Anthropic said attendees would learn how Claude Managed Agents can run in the AWS environment that their department already trusts. That item named AWS only, while the webinar's broader walkthrough of rolling out Claude Code and Claude Desktop spanned Amazon Bedrock, Google Cloud's Agent Platform, and Microsoft Foundry. The other three agenda items dealt with what a department needs beyond model access, whom to bring in, and how to get started.